File checks (beta) extend Inference hooks, a Claude Enterprise feature, to files that members upload on claude.ai. With **Check files** on, the `file` event fires for a covered file before it is stored, and the organization's AI security server, an HTTPS service that it or its security vendor operates, allows or denies the file. The server can see the file's details, plus the whole file if an Owner turns on **Send file content**. Coverage is partial, so some uploads are never checked.